A small brewery's label workflow spans three places: a regulator's public web form, a desktop layout program, and an in-house batch database. The developer has been running a separate Claude conversation for each and copying results between them.

A single Messages API request can declare all three. The browser use tool (`browser_toolset_20260801`) goes in the same `tools` array as custom tools and other Anthropic-provided tools, including any version of the computer use tool that the chosen model accepts. The web form goes to the browser, the layout program to computer use, and the database to a custom tool.

Browser use and computer use work independently, and their positions are measured differently. A browser coordinate is a viewport pixel, while a computer coordinate is a pixel in the desktop screenshot. The application should apply each coordinate in the space of the tool that received it.